Questions about cookies and tracking, about a privacy policy, about data sharing practices, about children's data and about cross-border transfers are the five kinds of privacy inquiry that an in-house legal team can answer from a template with `/legal-response`. That command invokes the legal-response skill, part of the Legal Productivity Plugin that Anthropic publishes in its knowledge-work-plugins repository on GitHub. The skill groups these five sub-categories under a single response category named Privacy Inquiries.